**How do I look up a single federation issuer through the Claude API?**

I have the ID of an identity provider that my organization registered and want its details. Which endpoint is it?

**Answer:** Use Get Federation Issuer, which is listed among the beta organization endpoints of the Claude API:

```
GET /v1/organizations/federation_issuers/{federation_issuer_id}
```

It retrieves one federation issuer, meaning a registered external OIDC identity provider, by its ID (`fdis_...`). Put the ID in the path where `{federation_issuer_id}` appears. Authenticate with an OAuth access token that has the `org:admin` scope, because this endpoint does not accept Admin API keys.